**Vibe.co on the Claude Marketplace**

Vibe.co is a self-serve platform for streaming TV advertising with 500+ premium channels. It is listed on the Claude marketplace at claude.com/marketplace/plugins/vibe-co, where its tagline reads "Plan, launch and measure TV ads wherever you use Claude."

The idea behind the connection is that an advertiser handles TV campaigns by talking to Claude. Once the two are linked, planning, launching and optimizing a streaming TV campaign happen in conversation. Vibe.co's listing frames this as a change from the past. It claims that TV advertising used to require a big budget and weeks of back-and-forth, and that with Vibe.co and Claude "it takes a conversation."

Measurement is one part of the work. Claude can report five figures for Vibe.co campaigns: spend, reach, completion rate, conversions and ROAS (return on ad spend). The reporting can be broken down by campaign, channel, creative, geography or device. Claude can also help spot what changed, so that the advertiser is able to act quickly.

The other part is hands-on campaign work and lookup. Through the connection, Claude can build and edit campaigns and strategies, and it can upload video creatives, the ad videos that a campaign runs. It can browse TV inventory and search locations. For questions about the platform itself, Claude can get answers from the Vibe help center.